An assistant general counsel at a regional retailer remembers that one director missed the meeting and another abstained on a lease approval. She needs to be sure the written record reflects what really happened in the room.

The review checklist that the board-minutes skill in Anthropic's corporate-legal plugin tells Claude to add after the draft begins with these checks, to be verified before circulating:

```
□ All directors confirmed present/absent (check against actual attendance)
□ Quorum confirmed correct
□ Resolution language matches what was actually approved (check wording carefully)
□ Votes recorded correctly — any abstentions or dissents to note?
```

These items fall to a person because the skill drafts from meeting materials and attorney input and does not attend the meeting. An agenda shows resolutions proposed and votes expected. She compares the draft with actual attendance, confirms the quorum, checks the approved wording and notes the abstention.